A marketing lead at a scheduling-software company notices that some connectors in Anthropic's directory carry a Verified badge. He asks the engineering team to fill out whatever form earns that badge and gets their connector shown nearer the top.

No such form exists. Anthropic decides whether a listing receives the **Verified** label, and it also decides where in the directory a listing is placed. Neither has a separate application. For an MCP connector, the default outcome is approval as a Community connector, and Anthropic may escalate the listing to Verified review, where a reviewer tests each tool against the connector pre-submission checklist. The team can prepare by meeting that checklist. The **Request verified** option in the developer portal concerns the organization's own status and is separate from the label on a connector listing.